A small agency is shutting down a Model Context Protocol (MCP) server that went through fourteen releases. Jamal, who handles the cleanup, has started a shell loop that takes each release out of the public listing one at a time.

The loop is unnecessary. For servers in the MCP Registry (currently in preview), the `mcp-publisher status` command has an `--all-versions` flag that applies the `deleted` status to every version at once. With this flag, Jamal gives the server name and no version number:

```bash
mcp-publisher status --status deleted --all-versions --message "Project archived" \
  io.github.my-username/my-server
```

He swaps in the agency's server name and runs the command once. All versions drop out of discovery, while their metadata stays in the registry as a historical record, because the MCP Registry never permanently removes server metadata.